`messages.create` comes in two forms in the Anthropic Python SDK, and they differ in what they hand back. The direct call, `client.messages.create(...)`, returns the parsed `Message` object. The variant `client.messages.with_raw_response.create(...)` returns a raw response, from which HTTP headers and other response metadata can be read. Pick the second form whenever your code needs that header or metadata information from the Claude API.

```python
raw = client.messages.with_raw_response.create(
    model="claude-opus-5-6",
    max_tokens=1024,
    messages=[{"role": "user", "content": "Hello"}],
)
print(raw.headers.get("request-id"))
```